**Where `user_profile_already_linked` appears and what it reports**

`user_profile_already_linked` can come from two places in Claude Platform OAuth (beta). On the redirect to your app, it has two possible meanings: a different user profile already links this customer's organization to your app, or a different organization is already linked to your app through this user profile. From the token endpoint, `https://auth.claude.com/v1/oauth/token`, it means that the profile or the organization was linked another way after the approval but before you exchanged the code.